The comps-analysis skill in Anthropic's financial-services repository (market-researcher plugin) explains why a comparable company analysis should show quartiles instead of just the mean or median. In its reading, the 75th percentile is where "premium" companies trade, the median represents typical market valuation, and the 25th percentile is "discount" territory. The skill says this helps answer the question "Is our target company trading rich or cheap vs. peers?"